Where does each slice of a multi-turn Text Completions prompt end up once the code targets the Messages API in the `anthropic` Python SDK 1.x? The markers decide it. Text in a `HUMAN_PROMPT` turn becomes a message with role `user`, and text in an `AI_PROMPT` turn becomes a message with role `assistant`, alternating within `messages=`. Instructions written ahead of the first `HUMAN_PROMPT` are handled differently: they do not become a turn, and `client.messages.create()` receives them through `system=`.